Reviewing a pull request for a 3D-printing shop's order-intake agent, a team lead wants proof that the new per-task timeout helped. The median and p90 latency charts for this Claude API agent look the same as last week, so the lead suggests reverting.

Those charts are the wrong evidence. A task timeout is a stop, a limit enforced by the code or the API that the model cannot see; `max_tokens` and a cap on calls per task are the others. A stop is meant to sit above what healthy tasks need, and placed there it rarely moves p50 or p90. Its benefit appears in the worst case.

The team should compare the longest tasks before and after the change, and check the eval, because each time the stop fires an order gets no answer.